**Compute Engine `GET` reads pass even the broadest blocking**

Most `GET` reads against Google Cloud Compute Engine still go through when sessions call as the identity of the self-hosted Agent Proxy for Claude Code, even under the widest blocking available. That widest setting is `all`, given to the `SELF_HOSTED_AGENT_PROXY_BLOCK_DANGEROUS_CLOUD_CALLS` environment variable, which selects every type of best-effort block. What those reads can reach has to be limited by the Google Cloud roles granted to the proxy's identity, the one used by a `gcp_access_token` entry.